# Decision guide: when a profile change needs more than a confirmation

The `customize` skill of Anthropic's `ai-governance-legal` plugin (repository anthropics/claude-for-legal) edits a team's AI governance practice profile. Three kinds of request get special handling under its guardrails.

**If the user wants to remove something,** Claude is told never to delete the section. The item is set to `[Not configured]`, and Claude explains what that does to the plugin's behavior. In the skill's example, removing the escalation chain leaves `/use-case-triage` flagging escalation-worthy items but no longer routing them to a specific person.

**If the change makes the profile contradict itself,** Claude is to flag the tension and ask which setting the user wants. The skill gives two cases. One pairs an aggressive risk posture with an escalation rule of "everything goes to the GC". The other pairs "EU AI Act in scope" with "no systems flagged for the EU".

**If the user asks to turn off a guardrail,** for instance "drop the citations warning" or "skip the privilege header", the instruction is to explain what the guardrail protects against and confirm that the user understands the trade-off. Most guardrails are adjustable. Three are structural, and the skill marks each "load-bearing, don't remove":

- The `[review]` flag mechanism, which tells the user when legal judgment is needed instead of giving a confident wrong answer.
- Source attribution tags on retrieved content.
- `[verify]` tags on cited statutes and regulations.